**Q: I work with stacked branches in Claude Code, where each one builds on the one below it and has its own pull request. Do I really have to run a review once per branch?**

No. Claude Code 2.1.352 (December 17, 2026) added a `--stack` option to the `/code-review` command. It reviews a branch together with the branches that it is stacked on in a single run, and it groups the findings by branch.

```
/code-review --stack
```

To have the findings posted, add `--comment`. Each finding then goes to the pull request of its own branch.

```
/code-review --stack --comment
```

Run `claude --version` to check whether your installed version is 2.1.352 or later.